**I only want to recalculate cost basis for specific tokens in TRES Finance, but I know them by symbol. Where do the numeric IDs come from?**

The `triggerCostBasis` mutation targets assets through `assetClassIds`, an array of integers, so the IDs have to be looked up first. The tres-cost-basis skill in the TRES Finance plugin for Claude Code does this by querying `assetBalance` or `assetClass`. Its `assetClass` example returns each ID next to the symbol and name:

```graphql
query AssetClasses($limit: Int) {
  assetClass(limit: $limit) {
    results { id symbol name }
  }
}
```

Match your symbols against the results, then pass the corresponding `id` values in `assetClassIds` to recalculate only those assets.